**How would you build a "say something" nudge into an agent loop for Claude Sonnet 5.5, and when should it give up?**

Keep a counter in your harness, the code that runs the loop. Count consecutive tool-calling steps that send the user no text and no progress update. After several in a row, five for example, append a one-turn reminder after the latest tool results. Send it as a turn-scoped system message, a feature in beta, with wording like this:

```text
The user hasn't heard from you in a while: say in a few words what you're doing, then continue.
```

If the turn stays quiet, stop after two or three reminders. Claude Sonnet 5.5 can treat frequent harness text after tool results as a possible prompt injection.